`path` is an optional string input shared by the `glob` and `grep` tools of the `agent_toolset_20260401` toolset in Anthropic's beta Managed Agents API. It names the directory root to search under. For both tools, leaving it out makes the search start from the runner's working directory. The following `glob` input sets it explicitly.

```json
{
  "pattern": "**/*.go",
  "path": "src"
}
```